An online shop owner gets so many pop-ups from his mail assistant that he has stopped reading them, and every one is marked as pressing. The same automation also archives messages on a loose match.

His setup comes from the Claude Agent SDK email-agent demo (anthropics/claude-agent-sdk-demos), where listeners are TypeScript scripts that react to email events through a `context` object. The demo advises that a listener notify only when something is truly important, set an appropriate priority in the notify options, and provide relevant quick actions with its notifications. The `priority` option takes `"low"`, `"normal"` or `"high"`:

```typescript
await context.notify(`Supplier problem: ${email.subject}`, {
  priority: "high"
});
```

He keeps `"high"` for supplier problems and removes alerts for routine mail. The demo also warns that side effects such as archiving and starring are permanent, so he tightens that loose match.